**Comparison: two prompt lines that steer thinking, and what they do on Claude Fable 5.2**

Chat system prompts often inherit lines meant to limit a model's thinking. A move to Claude Fable 5.2 is the time to review them, since in Anthropic's testing certain instructions built for earlier models added cost, caused side effects, or lost their effect. Two common lines illustrate the last two outcomes.

| | "Answer directly without deliberating" | The "treat that answer as done" sentences |
|---|---|---|
| Origin | A line that Claude Fable 5.1 usually followed | Two sentences for chat system prompts in the Prompting Claude Opus 5.5 guide |
| Intent | Make the model think less | Treat an earlier answer as done and focus thinking on the new message |
| On Claude Fable 5.2 | Doesn't stop thinking at `medium` effort and above | In testing at `high` effort, less thinking on follow-up questions |
| Drawback | The line doesn't do its job | The model became far less likely to point out mistakes in its earlier answers |
| Action | Remove it and lower the effort level | Omit where re-examination matters, and test elsewhere |

Effort is the setting that governs how much Claude Fable 5.2 thinks, which makes it the right control when the first line fails.

The second line calls for a product judgment. A math tutoring chat in which students build on a previous solution needs Claude Fable 5.2 to keep re-examining that solution, so the sentences stay out. For other products, check whether the model still flags its own mistakes with the sentences present, and adopt them only after that test.